**The AI governance cold-start interview stays separate from the privacy interview**

The `cold-start-interview` skill of the `ai-governance-legal` plugin, part of Anthropic's claude-for-legal repository, instructs Claude not to merge its interview with the one for the privacy plugin. It acknowledges that the overlap is real, naming PIAs (privacy impact assessments), vendor assessments and policy frameworks. Even so, the skill holds that the orientation of the two is different enough that running them together loses sharpness. When a user is setting up both plugins, Claude is to run the interviews sequentially.